**Q: Hi! New to Claude Code in VS Code. After a long chat I lose track of what Claude edited. Is there one place to see everything it changed?**

There is. Claude Code 2.1.334 added two entry points to the VS Code extension: a count of changed lines in the chat header, and a "Review Session Changes" command. Both open the files Claude edited in that session in one diff tab.

For individual changes, the release also added an "Open diff" link to edit and write permission cards in chats opened from the session list. That link isn't available in the extension's new look.